A static-site generator written in Java is gaining a helper that lets Claude run shell commands and edit template files. Autocomplete offers the maintainer two families of similarly named classes, and he cannot tell which to pick.

The Claude API Java SDK splits its tool classes by endpoint. Non-beta classes are named `Tool*` and sit in `com.anthropic.models.messages`. Two of them match this helper: `ToolBash20250124` for the bash tool and `ToolTextEditor20250728` for the text editor tool.

```java
import com.anthropic.models.messages.ToolBash20250124;
import com.anthropic.models.messages.ToolTextEditor20250728;
```

The other family, `BetaTool*`, belongs to the beta endpoint and sits in `com.anthropic.models.beta.messages`.

The client path decides between them. Code that calls `client.messages()` uses the `Tool*` classes, while code that calls `client.beta().messages()` uses the `BetaTool*` classes. The site generator calls `client.messages()`, so the two imports above are correct for it.